**When I dump a Zoom bot's I420 frame to disk, the U and V planes are each half the width and half the height of the Y plane, correct?**

Correct. In the meeting-bots guide from the partner-built Zoom plugin for Claude, saving a raw I420 (YUV 4:2:0) frame means writing the Y buffer at width × height bytes, followed by the U and V buffers at (width/2) × (height/2) bytes each:

```cpp
yuvFile.write(data->GetYBuffer(), width * height);
yuvFile.write(data->GetUBuffer(), (width/2) * (height/2));
yuvFile.write(data->GetVBuffer(), (width/2) * (height/2));
```

That option keeps the raw YUV for later processing. The guide's second option is converting the frame to OpenCV for real-time processing, which requires copying the planes into a contiguous buffer first.